For a fact-checking tool used in a newsroom, an engineer builds a dashboard counting how often the agent bumps into its list of permitted sites. The counter climbs for page downloads and stays at zero for searches, so she suspects that search filtering is broken.

The two web tools in Claude Managed Agents handle their domain lists (`allowed_domains` or `blocked_domains`) differently at run time. A `web_fetch` call to a URL outside the tool's list returns an error result to the agent: the `agent.tool_result` event has `is_error: true`, and its content names `url_not_allowed`. `web_search` silently omits results outside its list, with no error to count.

Her dashboard can track blocked fetches by watching `agent.tool_result` events for `is_error: true` and `url_not_allowed` in the content. A zero for searches is the expected reading; to check the filter she inspects which hosts appear in the returned results.